An online furniture shop uses an agent to rewrite product descriptions every evening. The catalog is frozen for a two-week sale, so the automatic job has to stop, although the team may still want an occasional one-off pass.

Pausing fits this case. In Claude Managed Agents (beta, header `managed-agents-2026-04-01`), a scheduled deployment creates agent sessions on a cron schedule, and pausing it suppresses the scheduled triggers from that point on. With the Python SDK:

```python
client.beta.deployments.pause(deployment.id)
```

The raw HTTP form is `POST /v1/deployments/{deployment_id}/pause`. Afterwards the deployment has `paused_reason: {"type": "manual"}`.

Two things keep working. A session that was already running when the pause arrived continues, so tonight's rewrite is not cut off by the call. Manual runs are also still permitted while paused, which gives the team its one-off pass through `client.beta.deployments.run(deployment.id)`.